**Serving different configuration to different Claude Desktop versions**

An organization whose devices run several Claude Desktop releases can have its bootstrap server, which returns each user's configuration as JSON, tailor the reply to the client. The server needs two facts. The caller's release arrives in the request's `User-Agent` header, in the form `Claude/<version>`. The earliest release that reads a given key is recorded in the published bootstrap schemas: every configuration key in both of them has an annotation for it, called `x-availableInVersion`.